**Q: Claude Tag lists several Datadog options when I add a connector. I assumed a Datadog key works anywhere, so can I just choose the first one?**

That assumption will break the connection if your account isn't on that entry's site. Datadog runs a separate API host for each of its sites, and a key is valid only against the site it belongs to. The entry you select in Claude Tag's connector list therefore has to match your Datadog account's site. The plain **Datadog** entry is for US1 (`api.datadoghq.com`); an account on the EU site, for example, needs **Datadog (EU)** at `api.datadoghq.eu`.